**I saw that Anthropic's Admin API has webhooks now. Can I just start subscribing to any organization event?**

Not any event, and not without asking first. Organization webhooks arrived in the Admin API on October 20, 2026 as a beta, with access requested through your Anthropic account team. Requests use the `webhooks-2026-10-07` beta header.

The `/v1/organizations/webhooks` endpoints register webhook endpoints for two event types, both about user profiles, the feature that tells Anthropic which end customer each Claude API request is for. One event type covers Anthropic restricting or banning one of your organization's user profiles. The other covers the end of that restriction or ban, so your system can learn both when a customer is affected and when that stops.